**Offered, but with limited availability**

Being on the model list of Claude Models on Google Cloud (Anthropic managed) does not always mean unrestricted availability. Three entries are marked limited availability, and they span versions 5, 5.1 and 5.2 of a single family. That family is Claude Mythos: Claude Mythos 5 is `claude-mythos-5`, Claude Mythos 5.1 is `claude-mythos-5-1`, and Claude Mythos 5.2 is `claude-mythos-5-2`.